**Q: What habits keep a long multi-turn session healthy on Claude Mythos 5.2? We wrote our own history manager.**

Return every `thinking` block exactly as you received it on each turn, and that includes the empty ones. Treat the history as append-only too: add new messages at the end and leave earlier content alone. As a side benefit, an append-only history keeps the prompt cache warm.

Since your code builds the `messages` array itself, test it against `claude-mythos-5-2`. Run a session with the `thinking-binding-controls-2026-08-01` beta header and `prefix_mismatch_behavior: "drop_block"`, log `input_transformations`, and fix each `prefix_binding_mismatch` entry that turns up.